**Claude opened a page on a host I blocked**

*I blocked a domain in our Claude Tag bundle, and then Claude opened a page from it anyway. I thought a block was total?*

A block has a gap here. In an Anthropic-hosted environment, pages that Claude opens with its built-in fetch tool obey the environment's network access setting, and a domain block doesn't apply to them. The environment is the compute configuration that a channel's sessions run in. To stop the fetch tool from opening that host, set the environment the channel's sessions use to a network access level below **Full access**, and make sure the level leaves the host out. This takes effect in new sessions.